An auction house streams previews of its lots, and its developer, Kwame, needs the auctioneer to run the call while bidders simply attend. He is looking for where that difference gets set.

In a Zoom Video SDK JWT, the signed token used to join a session, the `role_type` field carries it. The value 0 means participant and 1 means host. The example backend endpoint in the Zoom plugin for Claude, built for the Zoom Video SDK UI Toolkit, reads a `role` from the request and places it in the payload:

```typescript
const { sessionName, role, userName } = await request.json();
// in the payload:
role_type: role, // 0 = participant, 1 = host
```

The plugin's React example sends `role: 1`, which makes that user a host. Kwame's app should produce a token with 1 for the auctioneer and 0 for each bidder.